**Managed settings warnings in Claude Code 2.1.290**

Managed settings got two new warnings in Claude Code 2.1.290, released October 5, 2026. One appeared when a managed settings file was a link to a file outside the managed settings folder. The other, shown in /status and doctor, appeared when managed settings ignored sandbox allowRead paths or allowed domains that the user had configured.